# Troubleshooting: blocked calls and flagged requests in Claude Code 2.1.314

These entries describe behavior that Claude Code 2.1.314 (October 30, 2026) introduced.

**Auto mode blocked a call, and I don't know what to do next.**
Read the block message. The release improved it to name the command, to say that Claude may retry and that auto mode checks again, and to send you to `/permissions` to review the call.

**I can't find the review tab in `/permissions`.**
Look for Recently blocked, the name the tab received in 2.1.314. If you have marked rows, check the footer before pressing Esc, because it tells you what Esc will do with them.

**Recently blocked won't let me approve a call.**
The tab was changed to refuse approval of any call you can't read in full. A terminal too short to show the call is one such case, so check the window's height.

**My hook allowed an MCP tool call, but a permission prompt still appeared.**
Check whether the session is a Cowork cloud session in auto mode. There, 2.1.314 made a hook's allow of an MCP (Model Context Protocol) tool call count as no answer. The decision passes to auto mode's classifier or to a permission prompt.

**A flagged request went to another model, though my configuration restricts models.**
This was a deliberate change. When `ANTHROPIC_DEFAULT_OPUS_MODEL`, `availableModels` or `deniedModels` leaves only an older Opus model, or leaves none, 2.1.314 changed flagged requests to retry on another model. Before the change, such a request ended in a refusal.